A snow-plow dispatch tool talks to Claude Platform through a thin wrapper that its maintainer wrote, with one function per URL path. He wants each function's docstring to say how data sent to that path is handled, and he doesn't know which paths share a rule.

Three paths are covered by the data handling rules of Claude Managed Agents, a beta product:

- `/v1/agents`
- `/v1/sessions`
- `/v1/environments`

One docstring fits all of them, and it needs two statements. First, Managed Agents is not eligible for HIPAA, and that holds for all its sub-features, including webhooks (notifications of major state changes). Second, it is not eligible for zero data retention (ZDR), with the exception of self-hosted Managed Agents under Legacy ZDR. For the `/v1/sessions` function he can add that sessions are stateful resources whose transcripts persist until he deletes them.